**When an address changes: what to update**

Hosts move and repositories get new names. A self-hosted Claude Managed Agents server matches addresses strictly, so these changes need a matching update on your side.

**The repository was renamed.** A Git host may redirect the old URL to the new one, but the server refuses redirects. Give sessions the new URL.

**The project moved into a GitLab subgroup.** The URL now has more than one owner and one repository name, and the server can't use it. Switching to SSH is no way around this, because the server supports neither SSH nor Git LFS.

**The Git host has a new name.** Suppose `git.example.com` becomes `eu.git.example.com`. The old entry in `git.allowed_hostnames` doesn't cover its subdomains, and wildcards aren't available, so add the new name in full. Until then, URLs on the new host get a `400`. The error text says that the URL must be on `github.com` even when you list other hosts, so check the list before you trust the wording. Don't remove the setting during the move, because without it the server accepts no repositories.

**The Git host changed port.** An entry without a port allows 443. An entry such as `git.example.com:8443` allows that one port.

**An OAuth-protected MCP server moved.** For workload authorization grants, each entry in `agent_identity.wag.authorization_servers` links an authorization server's `issuer` to `urls`, the URL prefixes of the MCP servers that it protects. Both fields are required. A prefix matches only on the same scheme, host and port, and by whole path segments, so a new port or a renamed first segment needs a new prefix. A prefix without a path covers every path on that host and port. If the authorization server itself moved, copy the exact issuer URL from its metadata.